Three groups of Claude API tools cannot be given sample inputs: server tools, the computer use toolset and the browser use toolset. That leaves two groups that can, namely the tools a developer defines and the client tools that Anthropic defines. For those, the samples are written directly into the tool's normal `tools` entry, and the request is sent without any beta header and outside the SDK's beta namespace. The field that carries them is `input_examples`, an array whose items show Claude how the tool should be called.